**My understanding is that the lockout reminder in Claude for Manufacturing's breakdown-diagnosis skill only appears when a safety problem has been flagged. Is that how it works?**

That isn't how it works. The breakdown-diagnosis skill tells Claude to open every diagnosis with the same line, whether or not the safety flag is set:

> "Follow your plant's lockout procedure before anyone works on this machine. This is not a safety assessment."

When the skill's `safety_flagged` field is false because no safety trigger showed up in the evidence, the line still stays. Its position is fixed as well: no step that sends anyone to the machine may appear above it.